# Worked Example: Tracking a Zoom Meeting from Creation to Attendance

Among the references in the Zoom plugin (`partner-built/zoom-plugin` in Anthropic's `knowledge-work-plugins` repository) is a four-step example of meeting creation with event tracking. It fits the "skill chain" that the webhooks subscriptions reference labels REST API → Webhooks: create a meeting, subscribe to events, and so follow the meeting lifecycle. A skill chain combines REST API calls with event-driven workflows.

The example relies on a helper that updates the webhook subscription:

```javascript
async function updateWebhookSubscription(accessToken, events) {
  const response = await axios.patch(
    'https://api.zoom.us/v2/webhooks/options',
    { events },
    {
      headers: {
        'Authorization': `Bearer ${accessToken}`,
        'Content-Type': 'application/json'
      }
    }
  );
  return response.data;
}
```

The chain itself runs as follows:

```javascript
// Step 1: Subscribe to meeting events (one-time setup)
await updateWebhookSubscription(token, ['meeting.started', 'meeting.ended']);

// Step 2: Create meeting via REST API
const meeting = await createMeeting(token, { topic: 'Team Standup', type: 2 });

// Step 3: When meeting.started webhook arrives, track it
// Step 4: When meeting.ended webhook arrives, process attendance
```

Step 1 is done once, as setup. The reference lists the scopes that govern webhook settings: `webhook:write:admin` is required to modify them, and `webhook:read:admin` is required to view them.

Step 2 creates a meeting with the topic "Team Standup" through the REST API, using a `createMeeting` call. Steps 3 and 4 depend on notifications from Zoom: the application tracks the meeting when `meeting.started` arrives and processes attendance when `meeting.ended` arrives.

Those notifications go to an HTTPS endpoint that must be publicly accessible. During local development, the plugin's reference recommends exposing the local endpoint with ngrok:

```bash
ngrok http 3000
```